An application that streams from the Claude Messages API receives a response in incremental events, and a stream can be interrupted by network issues, timeouts or other errors. Recovery code has to keep track of the content received so far and deal with the failure. The recommended practice is to use what the SDK already provides for both jobs: its built-in message accumulation, which gathers streamed content into a message, and its built-in error handling capabilities.